# Rollout log: a ticket-triage service goes from Claude Haiku 4.5 to Claude Sonnet 5.6

The service in this example runs on Claude Models on Google Cloud (Google managed), asks for structured JSON output, and uses the advisor tool, a beta feature in which the model gets advice from an advisor model. Switching to Claude Sonnet 5.6 surfaced four items.

**1. The endpoint.** The service was configured with a regional endpoint. Regional endpoints on this platform don't serve Claude Sonnet 5.6, so the team picked from the two kinds that remain: global or multi-region.

**2. The output parameter.** Requests carried `output_format` and no `structured-outputs-2025-11-13` beta header. Claude Sonnet 5.6 returns a 400 error for that combination. The parameter is deprecated, so the team moved its value to the replacement field, whose spelling depends on the SDK:

| Language | Field |
|---|---|
| Default spelling | `output_config.format` |
| Ruby | `output_config.format_` |
| Java, PHP | `outputConfig.format` |
| C#, Go | `OutputConfig.Format` |

Code arriving from Claude Sonnet 4.5 needs the same change.

**3. The advisor.** The configuration named Claude Opus 4.8, which produces a 400 error on Claude Sonnet 5.6, as Claude Sonnet 5.5 would. Ten models qualify: Claude Opus 5.6, 5.5 and 5; Claude Fable 5.2, 5.1 and 5; Claude Mythos 5.2, 5.1 and 5; and Claude Sonnet 5.6 itself. The team chose Claude Opus 5.6.

**4. The dashboard panel.** A planned panel was meant to display the advisor's text next to each ticket. On Claude Sonnet 5.6 the advice arrives in an `advisor_redacted_result` block, encrypted, and application code has no way to read it. The panel was dropped.